**Messaging and Vidcast in the Webex Suite MCP: a comparison**

Two of the three areas covered by the Webex Suite MCP, listed in the Claude marketplace as Webex for Claude, are messaging and Vidcast, which holds video content. They differ in what a user can search, what comes back and what can be changed.

**Search.** On the messaging side, a user in Claude can search across all their Webex spaces and messages, and the tool list includes `webex-search-spaces` and `webex-search-messages`. Vidcast search reaches org-wide Vidcasts, and its search tool is named `vidcast-search-videos`.

**Retrieval.** Messaging lets a user read messages and download files without opening Webex. Its tools include `webex-get-message` and `webex-get-space`. With Vidcast, a user can browse their own videos, find ones shared with them, and get a transcript or highlights from any video. The tool names for this work are `vidcast-list-my-videos`, `vidcast-list-shared-with-me`, `vidcast-get-video-transcript` and `vidcast-get-video-highlights`.

**Taking action.** The messaging capabilities go beyond reading, since a user can send messages, share files, and create and manage spaces. The tools `webex-manage-space` and `webex-manage-membership` belong to this group. The five Vidcast tools, by contrast, are all named for getting, listing or searching.

The listing's example prompts show the difference. "Create a new space called 'FY27 Planning'" makes something new in Webex, whereas "Show me videos that were shared with me in this week." asks for existing content.